**Q: Board meeting next week, and I'm tired of building slides by hand. Can Claude make an actual PowerPoint with charts, or does it only outline the talking points?**

It can make the presentation itself. Claude's PowerPoint Skill generates professional multi-slide presentations with charts and formatted text, which the Claude Cookbook notebook "Claude Skills for financial applications" (October 15, 2025) describes as suited to board meetings or investor updates. Its example is a 4-slide Q4 2024 executive summary with a column chart and a line chart.

The notebook selects the Skill in Python through its own `create_skills_message` helper, which sends a beta request to `claude-sonnet-5-5` and downloads the generated file:

```python
ppt_response, ppt_results = create_skills_message(
    client,
    executive_ppt_prompt,
    [{"type": "anthropic", "skill_id": "pptx", "version": "latest"}],
    prefix="executive_summary_",
)
```